**The `BetaProjectTags` object**

`BetaProjectTags` is the object that Update Project Tags returns with HTTP 200, and it holds a project's tags. The method belongs to Claude's Admin API for project tags, in beta for eligible Claude Enterprise organizations. The example response carries `claude_project_id`, a `tags` map of tag keys to values, and `type` set to `project_tags`:

```json
{
  "claude_project_id": "claude_project_id",
  "tags": {
    "foo": "string"
  },
  "type": "project_tags"
}
```